**Do bash code execution errors use the same four codes as code execution errors?**

*I share one error enum between the code execution and bash code execution results in my beta Messages API client, since I believed the lists were identical. Are they?*

They differ by one value. The `error_code` of a `bash_code_execution_tool_result_error` in the beta Messages API is one of five strings: `invalid_tool_input`, `unavailable`, `too_many_requests`, `execution_time_exceeded` or `output_file_too_large`. The first four also make up the list for `code_execution_tool_result_error`, but `output_file_too_large` is on the bash list only. Add it to your handling for the bash case. The error object is placed in the `content` of a `bash_code_execution_tool_result` block:

```json
{
  "type": "bash_code_execution_tool_result_error",
  "error_code": "output_file_too_large"
}
```